# Decision Guide: Which zoom-meeting-sdk-windows Document Fits the Problem

The zoom-meeting-sdk-windows skill, found in the partner-built Zoom plugin of Anthropic's knowledge-work-plugins repository, matches common problems with the Zoom Meeting SDK for Windows to specific documents.

**Does the code fail to compile?** Open the Build Errors Guide. The skill reports that the SDK's own headers have dependency bugs, so the fault may lie there. `rawdata_renderer_interface.h` has only a forward declaration of `YUVRawDataI420`, which names the type without defining it. `meeting_audio_interface.h` isn't included by `meeting_participants_ctrl_interface.h`. The line `#include <cstdint>` is missing from the headers.

**Is the message an abstract class error?** Use the Interface Methods reference, the skill's lookup document for required virtual methods. The rule the skill gives has no exceptions: every virtual method of the interface needs an implementation, and methods that are conditional on WIN32 count too.

**Does authentication time out, or do callbacks never fire?** Both lead to the Windows Message Loop troubleshooting guide. A valid JWT (the authentication token) doesn't rule this cause out, because the skill says an absent message loop appears as an "authentication timeout" even then.

**Is the question "How do I implement [feature]?"** Read the SDK Architecture Pattern, the concept document that holds the universal implementation pattern.

**Is the difficulty finding a particular controller or feature?** Turn to the other document listed under Concepts, the Singleton Hierarchy. It is a navigation guide for the SDK's services, 4 levels deep.